`StreamedToolInput` is an internal helper in the Anthropic C# SDK that shares logic between the aggregators (the stable `MessageContentAggregator` and the beta `BetaMessageContentAggregator`). CLAUDE.md in anthropics/anthropic-sdk-csharp holds it up as the preferred pattern: sharing logic through an internal helper beats maintaining parallel copies. The sharing stops at the logic, however. The stable and beta public API types stay separate, with no shared base types or unified models, so that the two surfaces can evolve independently.